**Naming gotchas in the TRES Finance `report` query**

The `report` GraphQL query in TRES Finance has three names that are easy to get wrong, and the `tres-report-create` skill warns that mistakes here fail silently. Sorting uses the argument `ordering`, not `orderBy`. The download address is in the field `link`, a presigned S3 URL, not `downloadUrl`. The report type is in `exportFormat`, not `exportType`. The skill is part of the TRES Finance plugin for Claude Code.

```graphql
report(name: $name, ordering: $ordering, limit: $limit) {
  results { id name status link reportSize exportFormat createdAt }
}
```